**Is prompt caching something I turn on for a cost-cutting sprint and remove later, once we've tuned the model and effort on the Claude API?**

Keep it. Prompt caching is the first cost lever to apply to a Claude API workload, and it stays on permanently while you work through everything else. It belongs to the free wins, which lower the bill without lowering output quality, so there is no accuracy to win back by removing it. In Anthropic's measurements it was the largest single lever on every model and benchmark tested, cutting agent-loop cost several-fold at high hit rates. Treat that as directional and validate it on your own traffic. When you later tune models, remember that caches are per-model, so switching models mid-conversation breaks the cache.